An engineering lead at a marketing agency has a team that is already comfortable with simple arrangements of model calls. He wonders which designs to give them next.

Two are named as Advanced Workflows in the Building Effective Agents Cookbook: Orchestrator-Subagents and Evaluator-Optimizer. The cookbook sits at `patterns/agents` in the GitHub repository anthropics/claude-cookbooks and is the reference implementation for the blog post "Building Effective Agents" by Erik Schluntz and Barry Zhang. It separates these two from its Basic Building Blocks, which are Prompt Chaining, Routing and Multi-LLM Parallelization. A team that knows those three therefore has two listed workflows left. For detailed examples, the folder has Jupyter notebooks titled Evaluator-Optimizer Workflow (`evaluator_optimizer.ipynb`) and Orchestrator-Workers Workflow (`orchestrator_workers.ipynb`).